# Code Review: A Bash Script That Lists Skill Versions on Microsoft Foundry

The submitted script was meant to fetch all versions of a skill from the Claude API's beta List Skill Versions endpoint through Microsoft Foundry:

```bash
curl "https://$ANTHROPIC_FOUNDRY_RESOURCE.services.ai.azure.com/v1/skills/$SKILL_ID/versions?limit=5000" \
    -H 'anthropic-version: 2026-10-21' \
    -H "Authorization: Bearer $ANTHROPIC_FOUNDRY_API_KEY"
```

**The URL and credential do not match the Foundry form.** On Foundry the path begins with `/anthropic`, and the key goes in an `api-key` header.

**The page size is out of range.** The optional `limit` parameter has a minimum of 1 and a maximum of 1000. Omitting it gives pages of 20. A value of 5000 exceeds the maximum.

**One call does not guarantee every version.** The script needs to read `next_page` from each response, send that token as the `page` query parameter, and finish only when `next_page` is `null`.

A corrected first request, followed by a request for a later page with the token held in `NEXT_PAGE`:

```bash
URL="https://$ANTHROPIC_FOUNDRY_RESOURCE.services.ai.azure.com/anthropic/v1/skills/$SKILL_ID/versions"

curl "$URL?limit=1000" \
    -H 'anthropic-version: 2026-10-21' \
    -H "api-key: $ANTHROPIC_FOUNDRY_API_KEY"

curl -G "$URL" \
    --data-urlencode "limit=1000" \
    --data-urlencode "page=$NEXT_PAGE" \
    -H 'anthropic-version: 2026-10-21' \
    -H "api-key: $ANTHROPIC_FOUNDRY_API_KEY"
```

**Failures go unreported.** Please log the HTTP status along with `error.details.error_code` from the body. That field is where this endpoint reports `organization_on_hold` or `claude_code_key_creator_not_member`, each with status 400. The handler should also cover the general HTTP errors that any method can return.